`agent.thinking` contains none of the agent's thinking content. In Claude Managed Agents (beta) it is purely a progress signal, telling you the agent is moving forward through extended thinking. The content blocks of the agent's response come in `agent.message`. Another agent event, `agent.thread_context_compacted`, reports that the conversation history was compacted so that it fits the context window.